Suppose the very first attempt to install a self-hosted Claude Managed Agents Helm chart on a Kubernetes cluster ends in failure, for example this server install:

```bash
helm install cma-server kubernetes/server/chart --namespace cma-server -f cma-server-values.yaml --wait
```

Repeating the command right away is not the procedure. The failed release, here `cma-server`, has to be removed before the second try, and the command that removes it is `helm uninstall`.